**Q: If I send a GIF with 200 frames to the Claude API, am I paying for 200 images?**

No. The Claude API uses only the first frame of an animated GIF, so the other 199 frames are not used.

Anthropic's cache measurements give a concrete case. For the Claude Sonnet 5.5 runs of September 24, 2026, the one animated GIF in a 20-issue triage job was replaced with a PNG of its first frame, and the two counted as the same number of input tokens.

The practical consequence concerns content more than price. Anything that appears only later in the animation is not part of what the API uses, so check that frame one shows what you are asking about.